Bringing biomedical literature search to an organization on a Claude Team or Enterprise plan is a task for an organization Owner, and it happens in the admin area. Four steps are involved: navigate to Admin settings > Connectors, choose "Browse connectors", select "PubMed", and press "Add to your team". What the Owner has added at the end of that sequence is the PubMed connector, Claude's integration with the PubMed research database.